An event-planning app uses several cooperating agents to compare venues, and runs have become slow and costly. The developer can't tell whether a flaky tool is at fault or one of the agents is accumulating too much context.

Two tabs of the Inspector in the Console session viewer for Claude Managed Agents separate these causes. The Inspector is a side panel toggled with `d`, in the viewer that Developers and Admins find under **Managed Agents**, then **Sessions**.

On the **Tools** tab, every configured tool appears with its call count, failures and median duration. If the venue lookup fails often or takes long, she jumps to any of its calls from there. On the **Threads** tab, each thread shows its status, context size and cost. A chart plots context size for the current thread, and she can switch threads to look at the others.